**Endpoint for adding a cert to a tunnel?**

In Anthropic's Tunnels API, the operation is called Create Tunnel Certificate, and it is a POST to the tunnel's certificates path, sent with the required beta header:

```
POST /v1/tunnels/{tunnel_id}/certificates
anthropic-beta: mcp-tunnels-2026-06-22
```

Replace `{tunnel_id}` with the ID of the tunnel. The path has no `{certificate_id}` segment. The HTTP method matters, because a GET to the same path is List Tunnel Certificates rather than the create operation. Since the Tunnels API is in research preview, the endpoint may change without a deprecation period.